Meeting a platform's own criteria is not enough, alone, for a customer to be marked as eligible for Enterprise Frontier Safeguards (EFS) on that basis. The criteria must be ones Anthropic approved in writing, and the customer must have a direct agreement with the platform that serves them Claude. When both of those are true and the customer passes, the platform can set the mark with no need for Anthropic's eligibility list.